Step 2, "Gather Earnings Materials", belongs to the workflow of the earnings-analysis skill, which ships in the earnings-reviewer plugin of Anthropic's financial-services GitHub repository. It begins once the latest quarter has been searched for and confirmed. The step tells Claude to search for and open the actual documents for that quarter and warns it not to rely on training data. What Claude collects is sorted into three groups: primary materials, which are required; supplemental materials, gathered if available; and reference materials, used for comparison.